An embedded engineer has firmware source that compiles only on a lab machine with special toolchains. He wonders whether an analysis of its exposed code would need to compile it or download dependencies, and whether it would hand him a list of bugs.

The Default Attack Surface Reduction stage of the attack-surface-analysis skill, part of the Claude Security plugin for Claude Code, needs neither the toolchain nor the downloads. Its instructions say "Nothing of the target is built or run" and tell Claude never to reach out to the internet for any reason.

A bug list is not what it aims for either. It is not a bug-hunting stage. Its goal is to find code that the default configuration leaves reachable but never uses, and to gate that code. Individual vulnerabilities that turn up along the way count as a byproduct.